The Manual mode review in Claude Desktop on 3P with Amazon Bedrock, present in version 19.39161.1 or later, is a check in which the inference provider examines Claude's shell commands for Claude tab sessions. When the review flags a command, the outcome is fixed: the command doesn't run, and Claude doesn't ask the user whether to run it.